Key rotation, the KMS key's policy, the S3 Inventory configurations, and most of the bucket policy need a manual comparison with the CloudFormation template when you create Amazon S3 resources with your own tooling for Enterprise Frontier Safeguards (beta) customer-owned storage. The Claude Console's automated check verifies that Anthropic can use the key through Amazon S3 and looks at the two bucket policy statements that refuse roles from other setups, but it leaves the items listed above unchecked. That check is **Test setup** in the **Connect storage** dialog.